Staging and production for a parcel-locker dashboard use API keys from different workspaces. The developer prints a link for each Claude agent run, and the address has `default` written into it for both.

That word is correct only for a key in the Default workspace. The trace link for a Claude Managed Agents session follows this pattern:

`https://platform.claude.com/workspaces/<workspace>/agents/sessions/<session ID>`

`<workspace>` is `default` when the API key belongs to the Default workspace, and the workspace ID in every other case. In PHP, the session ID comes from the object that `$client->beta->sessions->create()` returns, so the workspace part can become a setting per deployment:

```php
$workspace = 'default'; // or the workspace ID of this deployment's API key
echo "Trace: https://platform.claude.com/workspaces/{$workspace}/agents/sessions/{$session->id}\n";
```